**Setup steps mention an API page and compliance scopes that I don't have**

*Following instructions for a Compliance Access Key in claude.ai, and my screen doesn't match. What should I check?*

Two things can cause this, whether the **API** page is absent from **Organization settings** or the compliance scopes are unavailable when you create a key.

The first is your role. The account you signed in with must be the organization's primary owner or an organization owner, since those roles create Compliance Access Keys in claude.ai.

The second is enablement: the Compliance API may not be turned on for your organization yet. In Claude Enterprise, the primary owner enables it on the API settings page in claude.ai. Under Centralized Management, a parent organization owner enables it at admin.claude.com instead.